Code needs to be able to find a Claude API sign-in before it can benefit from it. For a Windows developer who signed in through the `ant` CLI in a Linux environment on the same machine, that means launching the code in that environment too. The environment in question, where the curl script `curl -fsSL https://platform.claude.com/install/ant.sh | sh` installs `ant` for Windows users, is Windows Subsystem for Linux (WSL).